**How Claude Code Desktop assigns iOS simulators to parallel sessions**

The iOS Simulator pane in Claude Code Desktop streams an app running in Apple's iOS Simulator next to the conversation. It is in public beta on macOS for Pro, Max, Ultra, Team, and Enterprise plans. Enterprise organizations with a HIPAA configuration enabled and users of a third-party provider don't have it.

Parallel sessions, meaning several sessions running at the same time, draw on the same set of simulators. The wording of each prompt decides which simulator a session gets.

A prompt that names no simulator leaves the choice to Claude, which picks a running simulator that no other session is using. Skipping a busy simulator requires Claude Desktop v18.35363.0 or later. The hold is temporary: once Claude finishes responding in one session, another session can install its build on that same simulator.

A prompt that names a simulator gets it, even when another session is already using it. Naming a different one in each prompt, such as iPhone 17 and iPhone 17 Pro, gives every session its own.

Memory matters when other sessions occupy every running simulator. The limit is about one running simulator per 8 GB of the Mac's memory, and a simulator with some iOS services turned off (such as iCloud or push notifications) counts as half. Below the limit, Claude boots another simulator.

At the limit, Claude still boots a shut-down simulator in two cases: the user named it, or the task needs its device model or iOS version. In any other case, if no simulator comes free while Claude does other work, Claude asks before booting another. Asking at the limit also requires Claude Desktop v18.35363.0 or later.